Renata leads a small games studio and once asked her terminal assistant to check every level script in the repository. She wondered afterward whether a single request like that could start an endless number of background workers at the same moment.

Claude Code 2.1.217 put a limit on this. The release added a cap on concurrently running subagents, the agents that Claude spawns to work on parts of a task. The default cap is 20. Its stated purpose is to make sure one message can't fan out unbounded background agents.

If 20 is the wrong number for Renata's machine or project, she can override it with the environment variable `CLAUDE_CODE_MAX_CONCURRENT_SUBAGENTS`. That variable governs how many subagents run at once. A different variable, `CLAUDE_CODE_MAX_SUBAGENT_SPAWN_DEPTH`, controls how deeply subagents may nest.